**Adding the first server to the tunnel's egress list**

When the egress policy of the Claude Enterprise MCP tunnel Helm chart is enabled and no servers are listed, a default rule allows every pod in the release's namespace. That rule goes away as soon as one entry is written, so servers that depended on it must be listed together with the new one. A route alone isn't enough under this policy. The new MCP server also belongs in the top-level chart value `networkPolicy.egress.mcpServers`.